**One of our machines is pinned to a Claude Code build older than v2.1.239. Its `/goal` check-ins in `-p` runs don't seem to space out the way they do on my laptop. Is that a version difference?**

Yes. Check-ins ask Claude to review background work that is holding up a `/goal`. Before v2.1.239, only idle check-ins, the ones Claude Code starts on its own in an interactive session, backed off to longer waits. A check-in delivered at the end of a turn recurred at the first interval, 30 minutes by default. Since `-p` sessions receive check-ins only at turn ends, your pinned machine sees no backoff. From v2.1.239, both kinds double the wait each time, up to four times the first interval.